**Q: Which Claude Code hook event does which job? Short version, please.**

A: Hooks are scripts that run in response to Claude Code events, and the plugin-dev hook-development skill pairs its key capabilities with events as follows:

- **PreToolUse** validates tool calls before execution.
- **PostToolUse** reacts to tool results.
- **Stop** and **SubagentStop** enforce completion standards.
- **SessionStart** loads project context.

To check a file write before it happens, attach the hook to PreToolUse. To respond to what an edit produced, use PostToolUse. Stop applies when the main agent considers stopping, and SubagentStop is the similar event for subagents. The skill lists one more capability without tying it to an event: automating workflows across the development lifecycle.